The Trimble SketchUp connector for Claude is listed in the Claude marketplace with the description "Create and iterate 3D models for use in SketchUp." A connector here means an add-on that a user adds to Claude. This one turns a conversation with Claude into a 3D model, which the user can then take into SketchUp and continue revising.